Priya builds an assistant that should act the moment mail arrives from a partner's domain. Her current version checks the inbox on a timer and always lags.

Push delivery in the Model Context Protocol (MCP) Events extension (SEP-3415, created 2026-10-05, Final status) suits her, provided the server's event type supports push. The client sends one long-lived JSON-RPC request, `events/stream`, per subscription. On Streamable HTTP it is POSTed to the MCP endpoint, and on stdio it is written to stdin.

```json
{
  "jsonrpc": "2.0",
  "method": "events/stream",
  "id": 1,
  "params": {
    "name": "email.received",
    "arguments": { "from": "*@anthropic.com", "redact_pii": true },
    "cursor": null,
    "maxAgeMs": 300000,
    "heartbeatMs": 15000
  }
}
```

`name` and `arguments` identify the subscription. `heartbeatMs` is optional and only suggests how often the server sends keepalive messages. The SEP records the design as accepted, and the current MCP specification is authoritative for later changes.